**Which fields switch on help from a stronger model**

Maintaining a podcast transcript cleanup service, a developer already sends Messages API requests to `claude-sonnet-5`. She wants that model to be able to ask `claude-opus-5-6` for direction and wonders which model ID belongs where.

The Claude advisor tool covers this with two additions. Because the feature is in beta, the request carries the beta header `advisor-tool-2026-03-01`. The `tools` array also gains one entry:

```json
{"type": "advisor_20260301", "name": "advisor", "model": "claude-opus-5-6"}
```

The `type` must be `advisor_20260301` and the `name` must be `advisor`. The `model` inside this entry is the advisor, the higher-intelligence model that gives guidance. The top-level `model` of the request stays `claude-sonnet-5` and identifies the executor, the faster model that does the work and decides when to ask. The two models have to form a valid pair.